Before new screens, visual changes or a project's first design system are built, the Harness Loop plugin by Thinh Le provides a step for settling things like tokens, type scale and layout. This step is conditional, meant for when a user-facing interface is about to be built or altered. It is stage 1 of the loop, and the skill that performs it is `harness-ui-design`.